Two typed fields, a string and a boolean, can be requested from Claude by posting this body to the Messages API at `https://api.anthropic.com/v1/messages`:

```json
{
  "model": "claude-opus-5-6",
  "max_tokens": 1024,
  "messages": [
    {"role": "user", "content": "Extract the key information: John wants an Enterprise plan demo."}
  ],
  "output_config": {
    "format": {
      "type": "json_schema",
      "schema": {
        "type": "object",
        "properties": {
          "plan_interest": {"type": "string"},
          "demo_requested": {"type": "boolean"}
        },
        "required": ["plan_interest", "demo_requested"],
        "additionalProperties": false
      }
    }
  }
}
```

An SDK helper would fill in the format and parse the reply into a type automatically. Either way, the schema is sent in `output_config.format` with `type: "json_schema"`, which is how JSON outputs, part of structured outputs, are requested.